After a round of training sessions, Keisha, who leads a city's workforce development team, wants to know whether employees have actually started using Claude. Counting licenses tells her who could use it, not who did.

She asks the organization owner to open the Claude for Government Analytics page and read the **Active users** section. It shows how many distinct people used Claude over fixed periods, as daily, weekly, and monthly active users. A user counts as active if Claude answered them at least once in the period. Someone who sent fifty requests counts once, and someone who only opened Claude Desktop without getting an answer is left out. The periods are fixed, and the section shows one kind of seat tier at a time, either **Anthropic-managed tiers** or **Self-managed tiers**.